# Handover sheet: the weekly warehouse-inventory agent

This sheet lists what keeps our Claude Managed Agents (beta) workload running and where to look for each piece.

**What starts it.** A scheduled deployment runs the agent on a recurring cron schedule, and the executions are tracked as deployment runs. When runs stop appearing, check whether the deployment was paused or auto-paused. A deployment budget caps its spend.

**Where tools execute.** The inventory database sits on our network, so we use a self-hosted sandbox, declared with `config:{type:"self_hosted"}` and using `ANTHROPIC_ENVIRONMENT_KEY`. Our worker is started from the SDK with `EnvironmentWorker.run()`. The CLI also runs a worker, with `ant beta:worker poll`.

**What it remembers.** Notes persist between sessions in a memory store, attached through the `memory_store` session resource. Stores support preconditions, versions and redaction. In a self-hosted sandbox like ours, the SDK worker keeps a local copy synced.

**How definitions change.** The agent, environment and skills are version-controlled files synced by `ant apply`, with `claude-lock.json` beside them. Agent files follow `agents/<agent-name>/`. Change the agent only through its file, because an outside update makes the next `ant apply` refuse to run. For API calls from the shell, `ant` has `--transform` and `@file` inlining.

**How to inspect a run.** Open the session viewer in the Console to read the transcript, per-tool stats, cost and threads without writing code. In tickets, link the relevant event by adding `?event={event_id}`. The Console also offers named quickstart templates, which are useful when you start a new agent.